`experimental-ext-file-uploads` and `experimental-ext-filesystems` are two Experimental extension repositories for the Model Context Protocol (MCP), and they address different problems. The file uploads repository is about moving files between a client and a tool out of band. The filesystems repository is about operations on MCP Resources that go beyond a single read, such as listing, search and writes. Both are at the Experimental stage, where implementers have no guarantees and a design may change or disappear.